**The Access bundle list for Claude Tag gateways**

The **Access bundle** list in Claude Tag's gateway dialog shows only the bundles that the gateway isn't in yet. A gateway, the service you run between Claude and internal systems, may belong to several access bundles, and it applies everywhere those bundles apply. If the bundle step notes that the gateway is already in a bundle, that is information, not an error. Extending the gateway to more channels doesn't require another bundle: you can apply a bundle that already contains it to those places.